Newsroom editors complain that the fact-checking agents Tomas built on Claude keep digging while a story waits. He has no particular deadline to give them and does not want to rewrite prompts that already work.

Latency pressure, from the Claude Cookbook recipe "Multi-agent teams under latency pressure and budgets", fits his case. Every agent on the lead-and-helpers team is shown a shared elapsed-time line, such as `[elapsed 252s]`, before each turn. Tomas then adds one sentence saying that time matters at the end of the task prompt, and also at the end of every helper's brief, the instructions a helper is spawned with. That sentence is the only difference from the stock prompts, and its purpose is to make the team work faster. The recipe defaults to `claude-fable-5-1`; the approach has not been fully tested on Claude Opus 5 and earlier models, where the effect may vary.